A team making a research notebook in Go wants Claude to search the web, run shell commands, edit files and execute code. They have begun drafting four custom tool schemas by hand.

Claude Platform already defines all four tools, and the Anthropic Go SDK declares each with a version-suffixed struct wrapped in `ToolUnionParam`:

```go
Tools: []anthropic.ToolUnionParam{
    {OfWebSearchTool20260318: &anthropic.WebSearchTool20260318Param{}},
    {OfBashTool20250124: &anthropic.ToolBash20250124Param{}},
    {OfTextEditor20250728: &anthropic.ToolTextEditor20250728Param{}},
    {OfCodeExecutionTool20260120: &anthropic.CodeExecutionTool20260120Param{}},
},
```

The field name does not always mirror the struct name. `OfBashTool20250124` takes a `ToolBash20250124Param`, and `OfTextEditor20250728` takes a `ToolTextEditor20250728Param`. The empty literals work because the `Name` and `Type` fields of these structs marshal correctly at their zero value. Web search and code execution run on the server, while the notebook's own code handles `tool_use` blocks for bash and the text editor.